Nadia is writing her own add-on for Claude Code, and the working copy lives in a folder on her disk. Each time she changes something she installs it, tries it, and removes it again, and the cycle has become tedious.

Claude Code has a startup flag for plugin authors in this position: `--plugin-dir`. Starting Claude Code from the shell with `--plugin-dir` loads the copy of the plugin on disk for one session instead of installing it.

For Nadia, that removes the install and uninstall steps from her testing loop. She starts `claude` from her shell with the flag, tries the plugin's behavior in that session, and exits. The flag covers a single session, so she passes `--plugin-dir` again whenever she starts another test session.